**Q: I came across a plugin called `ip-legal` in Anthropic's claude-for-legal repository on GitHub. What kind of legal work does it cover?**

That is the IP Counsel Plugin, built for intellectual property practice in five areas: trademark, copyright, patent, trade secret and open source. On the enforcement side, it drafts and triages cease-and-desist letters and DMCA takedowns, and it works in both directions, for sending them and for responding to ones you receive. It runs first-pass trademark clearance and freedom-to-operate triage, which asks whether a product is blocked by someone else's patent. The plugin also reviews IP clauses in agreements, tracks registrations and their renewal deadlines, and checks open source license compliance.